Tomás keeps a searchable archive of his sales team's Zoom calls. Messages keep arriving from the speech-to-text service, and he wants to store only finished text, along with the time and a visible sign of how sure the service was.

The example `AssemblyAIClient` in the Zoom plugin's Linux transcription bot guide (partner-built/zoom-plugin in anthropics/knowledge-work-plugins) filters the stream for him. It parses each WebSocket message as JSON and acts only when `message_type` equals `"FinalTranscript"`. It then reads the `text` and `confidence` fields, prints both, and saves the text with a timestamp to a database.

```cpp
ws.on_message([](const std::string& message) {
    json result = json::parse(message);
    if (result["message_type"] == "FinalTranscript") {
        std::string text = result["text"];
        float confidence = result["confidence"];

        std::cout << "[TRANSCRIPT] " << text << " (confidence: " << confidence << ")" << std::endl;

        save_to_database(text, timestamp);
    }
});
```

In this example the confidence value is printed but is not passed to `save_to_database`.